# Worked example: granting Engineering write access to a ticket tracker in Claude Enterprise

Pluto, an example company rolling out Claude Enterprise, planned its connectors, the links that let Claude reach applications such as a drive or a wiki. Its plan recorded three things per row: the connector, who gets it, and the depth.

| Connector | Who gets it | Depth |
|---|---|---|
| Drive | Every group | Read-only |
| Wiki | Every group | Read-only |
| Ticket tracker | Engineering | Read-write |

Only the last row needs to go to the risk owner, the person who owns data risk, because it is the only one with write access. For every write row, an administrator brings three items:

- **The workflow that needs it:** Engineering files tickets all day.
- **The group that carries it:** Engineering.
- **The read-versus-write framing:** read access is the lower-risk level and lets Claude see the tracker, while write access lets Claude, acting as the member, change or overwrite information there.

This row fits the option of write access phased in with sign-off. That option applies when a workflow plainly needs Claude writing into a system, as with ticket filing or page updates, and the risk owner is comfortable with it. Under it, a group begins read-only like the rest and gains write access once the need is visible and approval is given. That order is the common pattern: write arrives after read.

Pluto's risk owner signed off on the grant. From that point Claude can change the tracker on behalf of Engineering members, and the risk rests with the owner who accepted it. Claude still inherits each member's own permissions in the tracker, so a record that a member cannot access remains out of reach through the connector.